A short script at a hiking-route planner loops over every IAM role that Anthropic assumes for the company's Amazon S3 bucket and adds permission for a replacement KMS key. The roles were written in-house, and the loop treats them all alike.

It needs two corrections. For customer-owned storage in Enterprise Frontier Safeguards (beta), a key change grants the new key to all the roles except `media-erasure`, so the loop should skip that one. Adding a grant also isn't the whole job for `transcripts` and `review`: their write conditions name the key, and those references have to allow the new key too.

This role update is the second step of the procedure for roles built with your own tooling. It comes after deleting the External Storage, which is the bucket's registration with Anthropic. Roles created by Anthropic's CloudFormation template or Terraform file don't support using another key.